# Which compliance activity type answers which question

The Claude API's `GET /v1/compliance/activities` endpoint filters by type through the `activity_types[]` query parameter, which cannot be combined with `exclude_activity_types[]`. The six types below cover API keys, Apple Watch sign-in and artifacts.

**Was a new API key made?** Choose `api_key_created` (`APIKeyCreated`). It carries the key's tagged ID in `api_key_id` and its optional `scopes`. The optional boolean `restricted_to_organization` shows whether the key was limited to the creating organization rather than given access across the whole parent organization.

**Did a watch sign in?** `apple_watch_login_succeeded` (`AppleWatchLoginSucceeded`) records that a user's Apple Watch was signed in to Claude through the Claude app on their iPhone.

**Was an artifact created?** Filter on `claude_artifact_created` (`ClaudeArtifactCreated`). Its `claude_artifact_id` is a tagged ID such as "claude_artifact_01HX...".

**Did someone try to reach an artifact and fail?** That is `claude_artifact_access_failed` (`ClaudeArtifactAccessFailed`). The artifact ID and version ID (`claude_artifact_id`, `claude_artifact_version_id`) appear when known, and `reason` gives the cause of the denial when one was recorded.

**Were an artifact's comments viewed?** Use `claude_artifact_comments_viewed` (`ClaudeArtifactCommentsViewed`). It includes `claude_artifact_id` and, when known, the `claude_artifact_version_id` whose comments were served.

**Was a published artifact taken down?** `claude_published_artifact_deleted` (`ClaudePublishedArtifactDeleted`) covers both deletion and unpublishing. The creator or an organization admin can be responsible, it can happen through the Compliance API, or Anthropic can do it, for example after a policy violation. A single artifact can have several of these records, such as when its deletion is retried.